**Q: One of the MCP servers in our legacy Claude requests is listed but disabled. We flipped `enabled` to false on it ages ago. How should that look after the upgrade?**

In the deprecated `mcp-client-2025-04-04` version of the MCP connector, that switch was `tool_configuration.enabled: false` inside the server's `mcp_servers` entry. When you migrate to `mcp-client-2025-11-20`, drop `tool_configuration` from the server entry and express the same state with an MCPToolset in the `tools` array of the Messages API request:

```json
"tools": [
  {
    "type": "mcp_toolset",
    "mcp_server_name": "example-mcp",
    "default_config": {"enabled": false}
  }
]
```

Set `mcp_server_name` to the `name` of the disabled server. This pattern has no `configs` object, because no individual tool is being turned on. The MCP connector, which links Claude to remote Model Context Protocol servers, is a beta feature.